**Q: We set `CLAUDE_CODE_DISABLE_WEB_FETCH` and added a `WebFetch` deny rule, so Claude Code mods can't make HTTP requests either, right?**

They still can. A mod, which is a plugin that runs code inside Claude Code, makes requests with `$.http.fetch` from the mods API. Turning off the WebFetch tool with `CLAUDE_CODE_DISABLE_WEB_FETCH` or a `WebFetch` deny rule doesn't stop those requests, whether you do it in managed settings or in any other settings file. The outcome differs when your organization's policy doesn't allow WebFetch: in that case Claude Code also refuses every mod's `$.http.fetch` request. Even that policy doesn't cover a program that the mod starts with `$.process.run`, which reaches the network with the user's own access.